**A prompt wording to avoid when asking Claude for boxes**

"Return bounding box coordinates between `0` and `1000`" is a request that Claude handles poorly, because it asks for normalized values. Rewriting it fixes the problem: name the format `[x1, y1, x2, y2]`, say that the pairs are the top-left and bottom-right corners, and add the words "in pixel coordinates". If downstream software expects a normalized scale, the application converts Claude's answer itself. The format to always request from Claude is absolute pixel coordinates.